**What kinds of apps is Claude's threshold compaction meant for?**

Two workloads fit it best. The first is chat-based, multi-turn conversation in which you want users to stay in one chat for a long period. The second is task-oriented prompts that need a lot of follow-up work, often tool use, where the accumulated content might exceed the context window. Both keep adding history, and threshold compaction, a beta feature of the Claude API, handles that by summarizing older context automatically once input tokens reach a threshold you set on the request. A long-lived assistant chat or a task with many rounds of tool calls matches these patterns.